**Glossary: screenshot terms for the computer use tool on the Claude API**

The computer use tool lets Claude operate a desktop through screenshots, mouse and keyboard actions that your application carries out. These terms come up when sizing and retaining those screenshots.

**Visual tokens.** The unit in which high-resolution-tier models (Claude Opus 4.7 and later) limit total image size. An image costs `⌈width / 28⌉ × ⌈height / 28⌉` visual tokens, with each quotient rounded up. On these models, size screenshots against the limit of 4,784 visual tokens rather than a pixel total.

**Scale factor.** The ratio by which your application resized a screenshot. Claude's coordinates refer to pixels in the full-display screenshots that it received, so the factor must be kept in order to map each coordinate back to a real screen position.

**Pruning.** Removing older screenshots from the conversation history. It is the recommended way to shorten history on models without preserved thinking.

**On-demand compaction.** A beta feature, and the recommended way to shorten history on models with preserved thinking, where pruning should be avoided.

**Invalidated thinking.** On a model with preserved thinking, removing a screenshot invalidates every later thinking block already in the history, and a request that includes those blocks can get a 400 error. An application that cannot use compaction and has to prune must drop the invalid blocks too. Claude carries on without that reasoning, which can cost more output tokens.

**Tool result clearing.** A token-saving measure that leaves thinking valid. It gives no relief from the API's limits on image count and request size, because cleared screenshots are still counted toward both.